Customer-managed key setup for Enterprise Frontier Safeguards (EFS, beta) on Claude Platform on AWS follows a fixed sequence:

1. Create the workspace, since the sample key policy requires the workspace's compartment ID.
2. Create the key in AWS KMS, in the same region as the workspace.
3. Register the key with Anthropic under **Encryption keys** in the Claude Console.
4. Select the key in the workspace's **Encryption key** setting.

Saving after the fourth step attaches the key for good; the attachment can't be undone.